A grant writer pastes the same background about her nonprofit into every new task she gives Claude. Projects remove that step. They are available on every Claude Cowork surface, and from a project she can start either a chat or a Cowork session, with Claude using the project's knowledge as context. She keeps the background in a project and starts her tasks from there on desktop, web, or mobile.

Two limits affect how she sets it up. A project tied to a local folder supports Cowork sessions on desktop only, so such a project won't serve for Cowork sessions on her phone or at claude.ai. Cowork also won't change a project's contents. When a session produces a budget narrative she wants to keep, she needs to add it to the project herself.